The UI Toolkit for the Zoom Video SDK should be left to manage most of the session lifecycle and rendering when an app uses it. That is the advice of the session lifecycle reference in the partner-built Zoom plugin, held in Anthropic's knowledge-work-plugins repository. For anything "custom", the reference asks for a check first: the developer should confirm whether the Toolkit exposes the capability or whether the underlying SDK APIs must be used. Its two examples of custom needs are a snapshot and screen-share detection.